**Seeing all organizations at once in Claude for Government**

*We run several organizations and I'm a tenant administrator. Do I really have to open each one separately to find out what's holding it up?*

No. The tenant view of the Claude for Government web portal covers every organization in your tenant, which is your agency's deployment. Open it with **Switch to tenant view** in the footer. Its **Readiness** page shows what is blocking each organization and where to fix it, so you can review all of them from one place. When you do need to work inside a particular organization, select its name in the tenant view, and that organization's admin view opens. The admin view is the same view that owners use to manage their organization.